Sessions of a Claude agent that reorganizes a publisher's large manuscript archive run for many turns, and the conversation swells with each one. The developer deleted several instructions from the top of the prompt, including one the agent clearly followed, and the bill did not move.

This matches a measured case. A cleanup removed a forced-reasoning ritual that was fully ignored and a plan-file instruction that was obeyed in 17 of 20 runs. Deleting all of it saved nothing, because per-run cost was bound by turn count and context growth rather than by opener text. The finding is sharper than "models ignore dead text": even the obeyed scaffolding was not where the cost lived.

The developer should measure her own agent's telemetry, such as tool rounds, output tokens and thinking tokens per case. If the trimmed prompt misses a cost bar named in advance, the prompt lever is exhausted.